Overrides at the session level in Claude Managed Agents (beta) apply to five agent fields: `model`, `system`, `tools`, `mcp_servers` and `skills`. They affect that one session, and the stored agent stays as it was. The `model` override needs care, since it replaces the agent's whole `model` object and the agent's `effort` is dropped. When the session needs a particular effort level, state it in the overriding object:

```json
{"id": "claude-opus-5-6", "effort": "high"}
```